**Scope of the Zoom plugin's design-mcp-workflow skill? Short list, please.**

The skill, part of the partner-built Zoom plugin in anthropics/knowledge-work-plugins, lists five topics that it covers:

1. MCP fit assessment
2. REST API vs MCP boundaries
3. Hybrid architectures
4. Connector expectations
5. Whiteboard-specific MCP routing

The first three concern whether Zoom MCP suits a task, where the line between MCP tool calls and REST API code falls, and designs that use the two together. Connectors matter because the plugin bundles Zoom MCP connectors, defined in its `.mcp.json` file. Whiteboard is the one Zoom product that the list names individually.